**Connector support by Claude app**

Connectors link Claude to outside services, and each Claude app supports particular kinds:

* **claude.ai on the web**: remote connectors, including MCP Apps, which display interactive content in the conversation
* **Claude desktop app**: remote connectors, plus local connectors installed as desktop extensions
* **Claude mobile app**: remote connectors
* **Cowork**: connectors and plugins

A remote connector is typically a service you sign in to, while a local one runs on your computer.